Tomás is building a code-formatting plugin for Claude Code in a local folder, `./formatter`, and wants to know how much it adds to Claude's context before he shares it. He has been pasting his descriptions into a word counter and guessing.

The command `claude plugin details`, followed by the plugin's name, reports that cost. It runs in the shell, not at the prompt of a running Claude Code session. The plugin also has to be loaded, which means installed, placed in a skills directory, or passed with `--plugin-dir` in the same command. Since Tomás hasn't installed his plugin, he passes the folder:

```bash
claude --plugin-dir ./formatter plugin details formatter
```

Once the plugin is installed, the shorter form is enough:

```bash
claude plugin details formatter
```